A build engineer named Tomas needs his agent to load two plugins at once. One sits next to the project code, and the other is in a fixed location on the build machine. He wonders whether the two kinds of location need different settings.

In the Python Agent SDK they don't. Plugins are written as a list, and each entry is an `SdkPluginConfig` dict, the type that configures plugin loading. Every entry has a `type` and a `path`:

```python
plugins = [
    {"type": "local", "path": "./my-plugin"},
    {"type": "local", "path": "/absolute/path/to/plugin"},
]
```

The first entry uses a relative path and the second an absolute one, and both forms can appear in the same list. Each `path` names the plugin's directory. Tomas sets `type` to `"local"` on both entries, as only local plugins are currently supported.